HyperFrames by HeyGen, a video-editing connector in the Claude marketplace, gives users two ways to continue once agents have edited their footage. One is to view the edits and keep iterating on them through Claude. The other, as HeyGen's listing describes it, is to open HyperFrames' studio and fine-tune elements and the timeline manually.